**We run the same agent on the Claude API, both Bedrock options, Claude Platform on AWS and Google Cloud. Which models let it think between tool calls in all of those places?**

Nine models have interleaved thinking (reasoning between tool calls) at available status in the Messages API across the Claude API, Amazon Bedrock, Amazon Bedrock (bedrock-runtime), Claude Platform on AWS and Claude Models on Google Cloud (Anthropic managed):

- Claude Fable 5.1 and Claude Fable 5
- Claude Opus 5.5, Claude Opus 5, Claude Opus 4.8 and Claude Opus 4.7
- Claude Sonnet 5.5 and Claude Sonnet 5
- Claude Haiku 5.5

Available means these aren't the beta case. Interleaved thinking comes with adaptive thinking on them and is on by default in the Messages API.